**New here: my email tool's `body` stops right where a quotation began**

*Python SDK, streaming, `eager_input_streaming` on. No error at all. Is this a bug?*

What you're seeing is how the parser behaves. The Python and TypeScript Claude SDKs assemble the streamed tool-input fragments (`partial_json`) with a tolerant partial-JSON parser. If the input contains a double quote that wasn't escaped, the parser treats it as the end of the string. Trailing garbage gets dropped. The result looks like an ordinary object with a shorter value.

With eager streaming the API doesn't validate the parameter first, so this reaches your code unchecked. The absence of an exception therefore tells you little. Validate the parsed input against the tool's schema before running the tool, and only run it when `stop_reason == "tool_use"`.